# Worked example: confirming a deletion while the reply streams

A cleanup script built on the Anthropic Python SDK gives `claude-sonnet-5-6` two `@beta_tool` functions, `list_files` and `delete_file`. Listing should start as early as possible, while deleting should wait for a person's approval.

By default, the tool runner (`client.beta.messages.tool_runner()`) runs a reply's tools only after the loop body for that reply ends. Setting both `run_tools_eagerly=True` and `stream=True` changes the timing: each tool runs as soon as the model finishes writing its call.

```python
runner = client.beta.messages.tool_runner(
    max_tokens=1024,
    model="claude-sonnet-5-6",
    tools=[list_files, delete_file],
    messages=[{"role": "user", "content": "Clean up the log files in /tmp/demo."}],
    stream=True,
    run_tools_eagerly=True,
)
for stream in runner:
    for event in stream:
        if event.type == "content_block_start" and event.content_block.type == "tool_use":
            if event.content_block.name == "delete_file":
                runner.defer_tool_call(event.content_block)

    held = runner.deferred_tool_calls
    if held and not confirm(held):
        break
```

Here `confirm` is the script's own function for asking the user. When a `delete_file` block starts, `runner.defer_tool_call()` holds it. The call has not run yet, and it waits until the loop body ends. After the stream finishes, `runner.deferred_tool_calls` lists what is held. If the user declines, `break` leaves the loop without running the deletion.

The `list_files` calls are not deferred, so they run during streaming. Eager calls run one at a time, in the order the model has moved on from them, and reading the stream waits while one runs.

Deferring `delete_file` matters for a second reason. A call that ran mid-stream cannot be taken back. If the reply is then cut short or the history is replaced, the model never receives the result and may request the same call again. Any call that is unsafe to run twice should be deferred.